An event-planning agent on Claude Opus 5.6 works through venue bookings with tools. Partway through, the app records a decision to move the dinner indoors and appends the bare sentence as a `role: "system"` message. The agent sometimes carries on with the terrace plan.

Claude Opus 5.6 might ignore text such as a decision or a handoff note in a mid-conversation system message unless a line introduces it. In the Claude Messages API, the opener depends on who wrote the text. Application text begins with "This app received the following while you were working." The end user's own words begin with "The user sent the following message while you were working." For the app's decision, placed after the `user` message holding the tool results:

```json
{
  "role": "system",
  "content": "This app received the following while you were working. The dinner has moved indoors."
}
```